**MCP prompts are user-controlled**

Prompts in the Model Context Protocol (MCP), the reusable templates that a server provides, are user-controlled. A prompt runs when the user explicitly invokes it, and nothing triggers it automatically. This differs from the other two server features: the model decides when to call tools, and the application decides how resources are used. A template such as "Plan a vacation" therefore waits until a person selects it.